**Briefing: recurring runs and new tools in the cash-flow-snapshot skill**

*Subject.* cash-flow-snapshot is a skill in Anthropic's Small Business plugin (GitHub repository anthropics/knowledge-work-plugins) that forecasts cash flow over 30, 60 and 90 days. It can be extended in two ways: by repeating on a schedule, and by taking in a tool that it does not list.

*Scheduling.* The skill is schedulable, and it has a monthly preset, described as a cash heads-up before the month turns. No separate command exists for this, because scheduling is a property of the skill itself. Claude is told to raise the option a single time, and to do so after a forecast that the business owner found useful. The suggested wording is:

```
Want this monthly, a few days before month end? That's when it's most useful,
and it's the same forecast you just got.
```

*Unlisted tools.* A connector is a link between Claude and an outside service such as Xero, Stripe or Shopify. The skill calls the connectors it names "the tested paths, not a wall." When an owner wants the forecast to draw on a tool that isn't connected or isn't listed, Claude is to offer `build-connector`. That route looks in the connector directory first and falls back to connecting through Zapier; it never hand-builds against a raw API.

*After connecting.* A tool brought in this way gets no special status. As soon as the connection exists, it takes part in the skill as any other optional connector would, and the same approval gates apply to it.